The label `loop:` in front of `for await (const event of stream)` gives a TypeScript client for Claude Managed Agents (beta) a way to stop following dynamic workflow runs from inside its `switch`. A plain `break` there only advances to the next event, so the finishing cases name the label. `openRuns` holds unfinished run IDs.

```typescript
loop: for await (const event of stream) {
  switch (event.type) {
    case "session.status_idle":
      if (openRuns.size === 0 && event.stop_reason.type === "end_turn") break loop;
      break;
    case "session.status_terminated":
      break loop;
  }
}
```

Python has no need for a label.